**`EPERM` for Claude Code's working directory on macOS**

On macOS, an `EPERM` error code from Claude Code for a working directory in `~/Desktop`, `~/Documents`, `~/Downloads` or iCloud Drive usually means macOS is blocking your terminal app from that folder. The block isn't specific to Claude Code. Other commands that read the folder fail the same way: `ls` reports `Operation not permitted` there, and adding `sudo` doesn't change the result.